`distinct_user_count` reports how many different users used a connector on the requested day in results from Get Connector Usage (`GET /v1/organizations/analytics/connectors`). This beta Claude API endpoint serves Claude Enterprise organizations and needs an API key with the `read:analytics` scope. In date-range mode, which `starting_date` turns on, the field is recomputed as an exact distinct count across the requested window. It is never produced by adding up the per-day values.